The `performance-report` skill of Anthropic's Marketing plugin works from five inputs. The first three are the report type, the time period (a reporting window such as last week, last month, last quarter or a custom date range) and the data source. The other two are marked optional: a comparison period, either the prior period or year-over-year, which supplies trend context, and a stakeholder audience, which decides between an executive summary style and a detailed analyst view.